Letting another organization's credentials work in Claude Managed Agents (beta) sandboxes is a one-sided change: an admin of the session's organization makes it, and the other organization takes no action. Running sandboxes miss the update, so it takes a new session to pick it up. The admin finds the ID of the credential's owning organization, opens the Claude Console's Security page and adds it to a list that holds at most 20 entries, labeled **Trusted organizations for sandboxes**.